**Decision guide: how should my application follow a Claude Managed Agents session?**

Claude Managed Agents offers several ways to see what an agent is doing. The right one depends on who needs the information and when.

**A user is watching a chat window and wants text to appear as it is written.** Use event deltas. They arrive on the session event stream and preview the agent's response text live, while the model is still producing it.

**A backend needs to react when something changes.** Use webhooks. They deliver notifications to an HTTPS endpoint of yours when events occur in your Managed Agents resources. A session changing status is one such event.

**A developer wants to review a run and its consumption.** Open the session viewer in the Claude Console. Together with the usage totals kept for each session, it answers two questions: what the agent did, and what it used.

**The session involves several agents and one of them needs attention.** Work with session threads. In a multiagent session, every agent does its work in a thread, and you can list threads, stream them, interrupt them and archive them.

**The user wants to keep talking while a slow tool runs.** This need concerns responsiveness more than observation, and async tools in Claude Managed Agents address it. With them, the agent carries on working and answers your messages while its tool calls are still running.

One product can have several of these needs. A research assistant might show event deltas in its interface, update a job record from a webhook about session status, and leave the session viewer to the engineers who investigate odd runs.